**My mail provider lists port 465: can self-hosted Managed Agents use it?**

It can't. Port `465` expects TLS from the first byte, and a self-hosted Claude Managed Agents server reports it as a settings error with `mail.port: 465 is a port for TLS from the first byte`. Put `587` in `mail.port` in its place. The mail server or port you choose also has to offer STARTTLS, which upgrades the connection to TLS. Where it's missing, the log says `the server does not offer the upgrade`, and you need a different port or mail server. Finish with a server restart.